**Q: I've always pruned stale text from old user turns before resending history. Still safe on Claude Opus 5.5 and Claude Fable 5.2?**

Not under the settings Anthropic tested on November 9, 2026. With adaptive thinking and `prefix_mismatch_behavior` set to `"error"`, removing a text block from an earlier user turn returned a 400 error on both models, the error from prefix checks on thinking blocks. The conversation had not been compacted (summarized), and the Messages API requests used `high` effort, no caching, one tool, and `tool_choice` set to `none`. Adding a tool to `tools` or rewording the system prompt failed the same way. The sample was small: one conversation of each kind per model, all on the Claude API.